A `bash` tool call that never runs is the outcome of launching the session container detached in a self-hosted Claude Managed Agents sandbox like the one in the MongoDB Atlas cookbook. With `docker run -d`, the launching script finishes at once, and the work item gets stopped before the container has claimed it. For this reason `on-work.sh` keeps its container in the foreground and waits for it to exit. The underlying rule belongs to `ant beta:worker poll`: when the `--on-work` script returns, a stop is posted, with no CLI option to disable it.